**Where to run setup when several hosts share a tunnel**

Picture a Claude Enterprise MCP tunnel deployed with Docker Compose on three machines, with a fix that calls for setup. Launching it on either of the added machines carries two risks: the tunnel can gain another certificate authority (CA), and that machine's certificate can be replaced. A research preview tunnel must be on release 3.0.0 or later for this repair. The single correct place for setup is the first host.